`sandbox.network.strictAllowlist` is a Boolean Claude Code setting that defaults to `false`. Set to `true`, it denies sandboxed commands access to hosts outside the allowlist instead of prompting for approval. In-process tools such as `WebFetch` still follow their permission rules. When the key is `false`, Claude Code allows, asks about, or refuses an unlisted host according to the permission mode, unless a setting such as `allowManagedDomainsOnly` refuses it first.

```json
{
  "sandbox": {
    "network": {
      "strictAllowlist": true
    }
  }
}
```